**Timeline: what the ap-processor skill does before a bill is coded**

The ap-processor skill in Anthropic's Small Business plugin handles accounts-payable (AP) bills. Several of its steps come ahead of coding, the stage at which a bill is assigned to ledger accounts.

**Once, at setup.** An owner without an AP label in their mail is offered one, along with a forwarding address to give to vendors. The skill describes this as a single change that permanently removes most of the manual work.

**At extraction, for each bill.** Claude is told to run a footing check, which tests whether line items plus tax plus freight equal the total. A mismatch is reported with both figures stated. The usual cause, the skill says, is a line cropped out of a photo, and that is the situation in which a plausible-looking guess is most damaging.

**Before coding: vendor matching.** The vendor name printed on the bill is matched to a ledger record. Differences in capitalization, a suffix such as "CO" or an appended number are common noise, so `Acme Supply`, `ACME SUPPLY CO` and `ACME SUPPLY #4412` usually refer to a single vendor.

**Also before coding: the duplicate check.** Any one of three conditions marks a likely duplicate. The first is a repeated invoice number from the same vendor, which the skill treats as a definite duplicate. The second is a matching vendor and total where the invoice dates fall within 5 days and one copy has no invoice number. The third is a vendor and total that were already staged or paid in the ledger in the last 90 days.